To send Claude Fable 5.1 a system reminder that the API clears at the next user message, a Python program has to enable the beta for turn-scoped system messages. It does so by passing `mid-conversation-system-clear-at-2026-08-21` in the `betas` list, along with the model ID `claude-fable-5-1`, its tool definitions and its message history. The call goes through the beta client of the `anthropic` Python SDK, where `client` is `anthropic.Anthropic()`:

```python
client.beta.messages.create(model="claude-fable-5-1", max_tokens=16000, betas=["mid-conversation-system-clear-at-2026-08-21"], tools=tools, messages=messages)
```